**Decision guide: what report-pack has Claude offer, and when**

The `report-pack` skill in Anthropic's Small Business plugin (repository anthropics/knowledge-work-plugins) produces a recurring report, called the pack, together with a short context snapshot, called the pulse, from the `business-pulse` skill. The questions below cover choices Claude faces around a delivery.

**Is the pack ready while the pulse could follow in a second message?**
Send them together. The skill rules out delivering the two as separate messages. The owner should get a single briefing and read it once.

**Has the owner just seen a run and found it useful, with no schedule offered so far?**
Offer the cadence, meaning the recurring schedule. This is the only time to do it. Offering it earlier, on a pack nobody has seen, is what the skill calls "a subscription pitch."

**Was the cadence already offered on an earlier occasion?**
Leave it alone. The skill allows one offer and then never another.

**Does the owner want the report to use a tool that isn't connected, or that the skill doesn't list?**
Offer `build-connector`. The connectors that `report-pack` names are the ones that were tested, and they do not limit what the flow can use.

**How will that connection be made?**
As `report-pack` describes it, `build-connector` begins with the connector directory. Zapier is the route otherwise. Hand-building against a raw API is never one of its methods.